**How long can a tool call run through a Claude Enterprise MCP tunnel?**

*One tool on our internal MCP server builds a report and takes around five minutes. Will that work through a tunnel?*

Five minutes is too long for a single call. A tool call through an MCP tunnel may run for a maximum of 240 seconds, a cap that falls under the size and timeout limits for connectors. Your report needs about 300 seconds, so design the tool so that each call finishes within 240.

Staying under the cap doesn't guarantee completion. A call in progress can also fail when the tunnel client's connections close, and longer calls face more of that risk. Make the report tool safe to call more than once.